A gym chain's class-scheduling assistant calls a booking tool, and its developer wants the eval report to show each conversation step by step instead of one pasted block of text.

The hillclimb eval report, which renders `report.html` from a `state.json` in the hillclimb state schema (v2), models this with the `Turn` object. A rep is one run of a test case, and its `transcript` is an ordered list of turns. Each turn needs a `role` and a `content` string. The role is one of `"system"`, `"user"`, `"assistant"`, `"tool_call"` or `"tool_result"`. Write `content` as markdown for system, user and assistant turns. For the two tool roles, put in the pretty-printed arguments or result.

```json
[
  {"role": "user", "content": "Book me into **Tuesday spin**."},
  {"role": "tool_call", "content": "{\n  \"class\": \"spin\",\n  \"day\": \"Tuesday\"\n}"},
  {"role": "tool_result", "content": "{\n  \"booked\": true\n}"},
  {"role": "assistant", "content": "You're booked."}
]
```